**I'm writing an onboarding checklist for teammates who set up Claude Platform on AWS. Which odd-looking moments can I tell them not to worry about?**

Three of them are expected behavior:

- **The wait during sign-up.** It takes a few minutes while AWS provisions the account. The page displays a static **Sign-up in progress** banner with no progress bar, so a motionless screen is normal.
- **A "Not found" message at sign-in.** It might show briefly during the redirect, and it can be dismissed.
- **An empty Usage page.** After the first API call, usage data can take a few minutes to appear in the Claude Console.

For the first one, add that they should stay on the page, because the redirect happens automatically.